Failures of a Model Context Protocol (MCP) server in Claude Managed Agents (beta) fall into two groups, each with its own type on the `session.error` event. Problems getting through to the server form the first group: a timeout, a network error, an HTTP failure unrelated to authentication, or an organization that has switched off the MCP connector. These are reported as `mcp_connection_failed_error`. Problems proving identity form the second: a vault credential that the server refuses, a server demanding authentication with no matching credential configured, or an unsuccessful OAuth token refresh. These are reported as `mcp_authentication_failed_error`.